# Reference card: who writes what in a Managed Agents session stream

Events on the session stream of Claude Managed Agents (beta Claude API) do not all come from the agent's replies. Some reflect input from the user or client, and others record traffic between threads. Sorting them by origin makes a transcript easier to build.

## Input from the user or client

- **Message.** `BetaManagedAgentsUserMessageEvent` is a user turn in the conversation.
- **Interrupt.** `BetaManagedAgentsUserInterruptEvent` pauses the agent's execution and gives control back to the user.
- **Confirmation.** `user.tool_confirmation` approves or denies a tool execution that is pending.
- **Custom tool result.** `user.custom_tool_result` is how the client supplies the result of running a custom tool.
- **Outcome definition.** `BetaManagedAgentsUserDefineOutcomeEvent` echoes a `user.define_outcome` input. The server generates an `outcome_id` and includes it in the echo, and the `span.outcome_evaluation_*` events that follow use it as their reference.

## Traffic between agents

| Event | Trigger | Destination |
|---|---|---|
| `BetaManagedAgentsSessionThreadCreatedEvent` | a child thread is created | parent thread's output stream |
| `BetaManagedAgentsAgentThreadMessageSentEvent` | an agent-to-agent message is sent | sender's output stream |
| `BetaManagedAgentsAgentThreadMessageReceivedEvent` | an agent-to-agent message arrives | target thread's input stream |

The sent event exists for observability, while the received event marks delivery. Placing the creation event on the parent's stream ensures that a client observing the session sees each new child.

## Using the card

A transcript view can place the first group in a user column and the second in a coordination column. It should also keep each echoed `outcome_id` so that evaluation events can be attached to the right outcome.